**Counting accepted and rejected Claude Code tool proposals**

How many Claude Code tool proposals were accepted and how many were rejected is recorded as two numbers in the beta organization Analytics API on the Claude platform. For one tool type, accepted proposals are counted in `accepted_count` and rejected ones in `rejected_count`, which are the fields of `BetaAnalyticsToolActionCounts`. The tool-by-tool view for Claude Code's file modification tools is the object named `BetaAnalyticsToolActions`.

```
accepted_count: number
rejected_count: number
```